**`grep` and the read-before-edit check in Claude Code**

Single-file `grep`, `egrep` and `fgrep` commands started satisfying Claude Code's read-before-edit check in version 2.1.160, released on June 2, 2026. After a file has been viewed with one of these commands, the Edit tool no longer requires a separate Read. The condition is that the command targets a single file.